**Getting a Team Chat client object with Rivet**

To obtain a client for Zoom Team Chat in JavaScript, the Rivet starter example in the Zoom plugin (part of Anthropic's knowledge-work-plugins repository) takes two steps. First comes a named import from the `@zoom/rivet/teamchat` module. Then an async function that runs immediately, written as `(async () => { ... })();`, wraps the setup and calls the constructor with an options object. The class being imported and built with `new` is `TeamChatClient`.

```javascript
import { TeamChatClient } from "@zoom/rivet/teamchat";

(async () => {
  const teamchatClient = new TeamChatClient({
    clientId: process.env.RIVET_CLIENT_ID,
    clientSecret: process.env.RIVET_CLIENT_SECRET,
    webhooksSecretToken: process.env.RIVET_WEBHOOK_SECRET_TOKEN,
    installerOptions: {
      redirectUri: process.env.RIVET_REDIRECT_URI,
      stateStore: process.env.RIVET_STATE_STORE_SECRET,
    },
    port: Number(process.env.RIVET_PORT || 8080),
  });

  const server = await teamchatClient.start();
})();
```